"Privilege inheritance" is the title of a warning near the top of the triage template in the `/demand-received` skill, part of the litigation-legal plugin in Anthropic's claude-for-legal repository. It states that the first-pass merit read and response posture recorded in the triage are attorney-client and/or work-product material. Distributing the triage beyond the privilege circle can waive protection over both the document and the reasoning inside it. Three examples are given: forwarding it to the business lead without marking, sharing it with the counterparty, and attaching it to an insurance tender without scrubbing.